A volunteer named Tomasz runs a small Model Context Protocol (MCP) server for a hiking club. Its trip-planning tool turns trail data into readable paragraphs by calling Claude itself, so every token that members generate is billed to him. He would like whoever uses the tool to cover that usage.

MCP sampling changes who pays. With sampling, the server stops calling the language model and asks the connected MCP client, the program that talks to the server, to make the call. That shifts both the responsibility and the cost of text generation from the server to the client: the client pays for token usage, and the server does not. Tomasz would replace his direct Claude call with a `create_message` request inside the tool function, and each client would need a sampling callback to answer it.